Two proposals sit in the backlog at a firm that builds scheduling software for public libraries. One says to keep glancing at the ready-made Claude Code charts in the Claude Console, which the team finds too coarse. The other says to set up an OpenTelemetry integration, and the only infrastructure engineer has no time for it.

A third option sits between them. The Claude Code Analytics API offers more detail than the basic Analytics dashboard in the Claude Console, without the complexity of the OpenTelemetry integration. It returns daily aggregated metrics for the organization's Claude Code users, such as sessions, commits, tool acceptance rates and estimated costs per model.

The engineer sends an HTTP request to `/v1/organizations/usage_report/claude_code` with a `starting_at` date and Admin API credentials, such as a Console Admin API key. The API is available on the Claude API.